When the Couchbase MCP server is already installed but its connection fails, the Couchbase plugin for Claude offers a skill for that situation. The same skill deals with the `CB_*` environment variables, and its general job is to walk the user through configuring the server inside their coding agent. It appears in the plugin as `couchbase-mcp-setup`.